"Voice and Intelligence: Building the Human Interface for Customer Experience" is a webinar hosted on claude.com and available on demand. It is a conversation between two speakers: Nikhil Gupta, CTO and Co-Founder of Vapi, and Marius Buleandra, who works on the Applied AI Team at Anthropic and is listed as a former YC founder. They discuss what happens when real-time voice meets frontier intelligence, and the new opportunities that this meeting opens for customer conversations.